**Paging through Compliance API users: do I use `after_id`?**

*My Activity Feed client pages with `before_id` and `after_id`. I figured the users list works the same way.*

It works differently. In the Claude Compliance API, `before_id`/`after_id` cursors belong to the Activity Feed. Directory endpoints such as List organizations and List organization users paginate with a token. When a response has `has_more` set to `true`, take its `next_page` value and send it, unmodified, as the `page` query parameter of the following request:

```bash
curl --fail-with-body -sS -G \
  "https://api.anthropic.com/v1/compliance/organizations/91012d09-e48b-438e-a489-1bebfd8fa6f9/users" \
  -H "x-api-key: $ANTHROPIC_COMPLIANCE_ACCESS_KEY" \
  -H "anthropic-version: 2026-10-21" \
  --data-urlencode "page=page_8aW5kZXgicG9zaXRpb25fdG9rZW5fOTE0"
```

The token in this example stands for the `next_page` value from your previous response.